**`mcpdo connect --oauth-debug`**

`--oauth-debug` makes `mcpdo connect` print each OAuth step to stderr in the `[oauth]` trace format of the MCP Inspector CLI. Tokens, codes and secrets are redacted.

```bash
mcpdo connect my-server --oauth-debug
```

With the flag set, the sign-in runs in the foreground before the daemon dials the server, so the command blocks even without a TTY. The trace covers `connect` only and does not include a refresh that the daemon makes later. `mcpdo` is an experimental client.